**A `401` on claude.ai logins behind a gateway**

When developers who authenticate Claude Code with a claude.ai login get `401` errors through an LLM gateway, one cause is that the gateway removed an OAuth capability the upstream needs. That capability rides in a comma-separated list of capability values whose contents shift between Claude Code releases, so a gateway filtering against a fixed allowlist is fragile. Pass the whole list through exactly as received. The header that holds it is `anthropic-beta`.